**Sign-offs that cannot be seen after the feature is switched off**

A developer of a real-estate listings site wants to remove an outdated security sign-off in claude.ai. His organization recently turned off the feature where those sign-offs lived. He cannot find the record and assumes that it was deleted.

The feature is Security posture, and the sign-offs are attestations: records of how the organization stands on a security control, stored as fields and a written comment. When Security posture is turned off or not available to an organization, Anthropic keeps both the fields and the comment.

During that time nobody can see or clear attestations or comments on the Security posture page. His record is still stored even though it is out of view. A team that wants an attestation cleared from that page has to do it while Security posture is on and available.